**PostToolUse hooks on interrupted turns**

PostToolUse hooks in Claude Code run on tool calls that finish after a new message has interrupted the turn. Claude Code 2.1.319 (November 6, 2026) made this change and set a time limit for the case: the hooks get up to 10 seconds to finish. The limit was stated for those late-finishing tool calls specifically.